An organization can use managed settings to permit only plugin-provided MCP servers in Claude Code. Under that restriction, adding a server fails with `Cannot add MCP server: your organization's managed settings allow only MCP servers that plugins provide`. Choosing the managed scope as the destination for a new server is a separate cause of refusal, reported as `Cannot add MCP server to scope: managed`.